The `stream` option of the beta tool runner, `client.beta.messages.toolRunner` in the Claude TypeScript SDK, changes what the runner yields. Set to `true`, it makes every pass of `for await (const messageStream of runner)` deliver a message stream covering one turn. The application iterates that stream for events, then awaits `finalMessage()` on it for the complete message.

```typescript
const runner = client.beta.messages.toolRunner({
  model: "claude-opus-5-6",
  max_tokens: 64000,
  tools: [getWeather],
  messages: [{ role: "user", content: "Compare the weather in Rome and Lisbon." }],
  stream: true,
});

for await (const messageStream of runner) {
  for await (const event of messageStream) {
    console.log(event.type);
  }
  const message = await messageStream.finalMessage();
  console.log(message.stop_reason);
}
```